Programming for every permutation of what a user might say takes extensive work, and some teams want to avoid scripted responses altogether. A team in that position, which often gets complex, open-ended inquiries and wants chats that are natural, nuanced and aware of context, matches two of Anthropic's considerations for picking a support chat model. Both point to Claude over other LLMs, since Claude handles wide-ranging inquiries without scripts or that programming effort.